A tennis club's developer keeps a file of hand-written interfaces describing what Claude sends for each mouse and keyboard action in the court-booking program. For screen capture there seemed to be nothing to describe, so that entry is just `{}`.

The file can be deleted. The computer toolset, in beta in the Python and TypeScript SDKs, has a ready-made input type for every tool. Four tools have no input fields (`screenshot`, `cursor_position`, `left_mouse_down` and `left_mouse_up`), and their types come from the same place as the rest.

```typescript
import type {
  BetaComputerKeyInput,
  BetaComputerScreenshotInput
} from "@anthropic-ai/sdk/resources/beta";
```

```python
from anthropic.types.beta import (
    BetaComputerKeyInput,
    BetaComputerScreenshotInput,
)
```

The base class `BetaAbstractComputerToolset20260801` is imported from elsewhere: `@anthropic-ai/sdk/helpers/beta/toolsets` in TypeScript and `anthropic.tools.computer` in Python.